Users of a home-brewing app chat with a Claude agent about each batch of beer. The "discard batch" button currently hides the row in the app's own table, while the conversation stays on the platform.

Each of those conversations is a session in Claude Managed Agents, created from a persistent agent and identified by its own ID. To remove one, the Anthropic Go SDK has the beta method `client.Beta.Sessions.Delete`:

```go
_, err = client.Beta.Sessions.Delete(ctx, session.ID, anthropic.BetaSessionDeleteParams{})
if err != nil {
    panic(err)
}
```

The session ID follows the context as a positional argument, and an empty `BetaSessionDeleteParams` struct completes the call. Two similarly named methods do other jobs: `client.Beta.Sessions.Resources.Delete` detaches a single resource, such as an attached file, from a session, and `client.Beta.Environments.Delete` removes an environment, the configuration that sessions reference.